**Anthropic's scope prompt on tasks with several readings**

Anthropic's scope prompt, an instruction that limits unrequested work by Claude Fable 5.1, includes a sentence for unclear coding tasks. It gives the model two kinds of evidence for choosing an interpretation, the task's wording and the surrounding code. The chosen reading gets implemented and recorded as an assumption in the summary, while the alternatives get no code.

```text
Where the task is ambiguous, implement the reading its wording and the surrounding code most directly support, state that assumption in your summary, and don't build for the other readings as well.
```